**HTTP 400 responses when listing Claude models**

A request to list models on the Claude API with `GET /v1/models` can fail in two kinds of ways. One kind is the set of general HTTP errors that every method may produce. The other is a pair of coded errors specific to this endpoint, both delivered with status 400, which means the status number alone cannot tell them apart. A handler distinguishes them by reading `error.details.error_code` in the body, where it finds either `organization_on_hold` or `claude_code_key_creator_not_member`.